**`diagnostics` versus `usage.cache_read_input_tokens`: which one should I trust when debugging the cache?**

Read both, since they answer different questions. On the Claude API, cache diagnostics compares the structure of your current request with the previous one and describes the first point of divergence in the response's `diagnostics` field. That comparison is independent of whether the prompt cache actually hit.

`usage.cache_read_input_tokens` covers the other half. It drops to zero when the cache is invalidated, but it doesn't say what changed. The `diagnostics` result tells you whether and where the two requests differ, and the usage field tells you whether tokens were read from the cache. Log the two side by side for each turn.